**Streaming a Response with the Claude API C# SDK**

Streaming delivers a model's reply as a sequence of events instead of one finished object. In the Claude API C# SDK, the entry point is `client.Messages.CreateStreaming(parameters)`. It takes a `MessageCreateParams` object describing the request, and the program reads the resulting `RawMessageStreamEvent` items with `await foreach`.

The parameters name a model, set a token limit and list the conversation's messages. This request asks `claude-opus-5-6` for a haiku with a limit of 64000 tokens:

```csharp
var parameters = new MessageCreateParams
{
    Model = "claude-opus-5-6",
    MaxTokens = 64000,
    Messages = [new UserMessageParam { Content = "Write a haiku" }]
};

await foreach (RawMessageStreamEvent streamEvent in client.Messages.CreateStreaming(parameters))
{
    if (streamEvent.TryPickContentBlockDelta(out var delta) &&
        delta.Delta.TryPickText(out var text))
    {
        Console.Write(text.Text);
    }
}
```

Inside the loop, two checks isolate the text. `TryPickContentBlockDelta` tests whether the event is a content block delta, an incremental piece of content. `delta.Delta.TryPickText` then tests whether that piece is text, and `text.Text` holds the characters to print.

Six methods of this kind exist on `RawMessageStreamEvent`:

- `TryPickStart`
- `TryPickDelta`
- `TryPickStop`
- `TryPickContentBlockStart`
- `TryPickContentBlockDelta`
- `TryPickContentBlockStop`

Their names leave off the `Message` or `Raw` prefix. Two of them contain the word "Delta", and the one that the text-printing loop needs is `TryPickContentBlockDelta`.